The Privacy Currency Watch in Anthropic's privacy-legal plugin, verified in May 2026, covers COPPA, the children's online privacy protection rule at 16 CFR Part 312. It records that the 2025 Amendments to COPPA had a compliance deadline of April 22, 2026, and directs readers to verify current status on the COPPA rule page of the Federal Trade Commission (FTC). The file adds a warning: "A plugin that knows pre-2025 COPPA looks competent while being stale."